Gabriel has taken over as operations lead from a colleague who left halfway through getting the organization verified with Anthropic. The handover note says only "in progress". To learn which steps were taken, he turns to the Compliance API's activity feed, `GET /v1/compliance/activities`, where four types describe organization verification. `verification_program_application_created` means the organization applied to a verification program, and `verification_evidence_submitted` means evidence was submitted for its verification. In the Verification Portal, linking an account to the organization is logged as `verification_portal_account_linked`, and unlinking a previously linked account as `verification_portal_account_unlinked`.

```
GET /v1/compliance/activities?activity_types[]=verification_program_application_created&activity_types[]=verification_evidence_submitted
```

These two types show Gabriel whether an application was made and whether evidence was sent. He then queries the link and unlink types to follow changes to linked accounts.